Managing context across large repositories, turning complex technical concepts into clear explanations, and reasoning about security with minimal false positives were the three strengths that settled one company's comparison of multiple AI models. Anthropic's case study attributes these strengths to Claude, calling its context management superior, and says they made it the clear choice. The company that ran the evaluation was CodeRabbit, which builds AI-powered code review for development teams.